**Reference card: how a tool definition maps to a function in programmatic tool calling**

Programmatic tool calling on the Claude API has two sides. Your client defines tools and answers tool calls, while Python code written by Claude runs in a code execution container (tool version `code_execution_20260120` or later). The table shows how each thing on your side appears on the other.

| On the client side | Inside Claude's code |
|---|---|
| A tool with `allowed_callers: ["code_execution_20260120"]` | An async Python function |
| The tool's arguments | One dict passed to the function |
| The text of the `tool_result` you send | The string the function returns |

**Enabling.** Adding `allowed_callers: ["code_execution_20260120"]` to the definition is what makes the tool callable from code execution. The field guides Claude and is not a hard block on direct calls, so the client should still be ready for a direct `tool_use` and should not treat the field as a security boundary.

**Calling.** Claude's code uses top-level `await` on the function. Because the return value is a string, the code parses anything it needs as structured data:

```python
rows = json.loads(await query_database({"sql": "<sql>"}))
```

**Concurrency.** The functions are async, which means several calls can run in parallel through `asyncio.gather`.

**What the client sees.** A call from the container stops the API response with `stop_reason: "tool_use"`. The response carries a `container` ID and a `tool_use` block, and the block's `caller` field names the code execution run responsible for the call. The client has to send back the tool result so that the code can complete.